`session.thread_idled` is a Claude Managed Agents webhook type for child threads only. It fires when a subagent thread is waiting for input, or when it paused because the session reached its budget cap. If the whole session pauses at the cap, a `session.status_idled` webhook fires as well, and the stream's `session.status_idle` event carries `stop_reason: budget_reached`. One exception applies: when another thread is waiting on a tool ask, that ask outranks the cap at the session level.